# Code review: a Python tool handler that serves only one call per turn

**Submitted code**, from a loop that calls Claude Sonnet 5.5 through the `anthropic` Python SDK with adaptive thinking (`run_tool` is the author's own function):

```python
block = next(b for b in response.content if b.type == "tool_use")
result = run_tool(block.name, block.input)
full_conversation.append({"role": "user", "content": [
    {"type": "tool_result", "tool_use_id": block.id, "content": json.dumps(result)}
]})
```

**Comment 1: later tool calls are dropped.** A `tool_use` block is Claude's request to run one tool, and Claude Sonnet 5.5 can issue several in one response when they are independent. In the Claude Cookbook's meetup example it judged a London weather lookup and an outdoor tech news lookup to be unrelated and asked for `weather` and `news` together. This code would leave `news` unanswered.

**Comment 2: match results by ID.** Each `tool_use` block has a `name`, an `input` and an `id` of its own. The two parallel calls in that run were `toolu_016w2JwNyoLzMzEVbLpH62xJ` and `toolu_01VbrLTn6hoqbSCzFdsJSTYm`. Set `tool_use_id` on each `tool_result` from the block that it answers.

**Comment 3: one user turn for all results.** When you add the loop over blocks, collect the results in a list and append once. That single user turn belongs after the assistant turn and ahead of the follow-up request.

**Comment 4: handle the empty case.** A response might report the stop reason `tool_use` while holding no such block. The Cookbook's loop prints a message and breaks in that situation.

**Suggested revision:**

```python
full_conversation.append({"role": "assistant", "content": response.content})
tool_use_blocks = [b for b in response.content if b.type == "tool_use"]
if not tool_use_blocks:
    print("No tool_use block found in response.")
    break

tool_results = []
for b in tool_use_blocks:
    tool_results.append({
        "type": "tool_result",
        "tool_use_id": b.id,
        "content": json.dumps(run_tool(b.name, b.input)),
    })
full_conversation.append({"role": "user", "content": tool_results})
```